**Q: I'm planning a long-lived MCP integration. Is Roots still part of the spec, or has it been removed?**

Roots is still in the Model Context Protocol (MCP) specification, but it is deprecated. The feature, which lets a client tell a server which filesystem directories and files are relevant, was deprecated as of protocol version `2026-07-28` through SEP-2577. Deprecation is not removal: under the MCP feature lifecycle policy, Roots stays in the specification for at least twelve months after the release of the `2026-07-28` revision, and only after that does it become eligible for removal. Twelve months is a minimum. For a long-lived project, note that new implementations SHOULD NOT adopt Roots, and existing ones SHOULD migrate away from it.